The Padlet connector for Claude includes tools for administering school and team libraries on Padlet, the visual board platform. Its Claude marketplace listing shows `bulk_invite_library_members`, `add_library_approved_domain`, and `create_library_saml_connection`. The listing also shows `get_library_oauth_settings`, `get_library_content_safety`, `get_library_attachment_type_settings`, and `get_library_invite_links`.